A one-shot breadth pass is available in `/claude-api hillclimb` when categorizing a Claude-powered app's remaining eval failures shows two things. Around a dozen dimensions each contribute <=2 failures, and the artifact being tuned has no coverage for any of them. The pass drafts minimal coverage for every uncovered dimension in parallel and then applies all the drafts at once, in a single round.